**Where a GitHub repository gets attached in Managed Agents**

To give a Claude Managed Agents session a GitHub repository to work in, mount that repository at the moment the session is created. Model, system prompt and tools belong on the agent object, while the mounted repository belongs to the session and is called a session resource. With the Anthropic Java SDK, the repository therefore goes into `SessionCreateParams` through `.addResource(...)`, and those parameters are passed to the beta method `client.beta().sessions().create(...)`.